A fundraiser preparing to visit supporters in another city needs a list of donors, filtered her way, and is told the data team can have it in two weeks. Syracuse University's advancement staff, the people who handle donor relations, used to face that wait. Anthropic's case study on Syracuse reports that Claude-powered search across the university's institutional data reduced donor query turnaround from two weeks to minutes, a result the study elsewhere describes as instant. Syracuse's data and AI team had connected Claude's models to institutional data to support fundraising, among other work, and advancement staff gained immediate access to filtered, personalized reports. Both the two-week baseline and the new turnaround are figures that Anthropic reported for Syracuse.